**Listing a plugin in a Claude Code marketplace**

To add a plugin to a Claude Code marketplace, the maintainer has to say what the plugin is called and where to fetch it. Those two things go in a new object in the `plugins` array of `marketplace.json`, under the required keys `name` and `source`; the fetch location can be written as a string or as an object. Manifest details such as `author`, `commands`, `hooks`, `version`, and `description` can sit in the same object, because an entry takes all `plugin.json` fields other than the directory listing fields.